Empty output from the command that retires the old tunnel client calls for one more try when you replace a connect token on a Claude Enterprise MCP tunnel running under Docker Compose. `NEW` is the client started with the new token, and `OLD` is the earlier one.

```bash
sleep 5; docker logs "${NEW:?}" 2>&1 | grep "at capacity" ||
  { docker logs "$NEW" 2>&1 | grep "relay authenticated" && docker stop "$OLD" && docker rm "$OLD"; }
```

If the retry also prints nothing, or the output is `at capacity`, remove the second tunnel client. The old client is stopped and removed, and you continue, only when the new client's logs contain `relay authenticated`.